Sorting secrets into a vault, an engineer at a fishing-fleet logbook company holds two keys and three scripts: one reads the backlog, one lists jobs, one ends a job. Which key goes with which?

For self-hosted Claude Managed Agents (beta), the Environments Work endpoints differ:

| Call | Organization API key | Environment key |
| --- | --- | --- |
| Queue statistics | Accepted | Accepted |
| Stop | Accepted | Accepted |
| List Work Items | Rejected | Required |

The listing script sends `Authorization: Bearer $ANTHROPIC_ENVIRONMENT_KEY`. The other two should use the organization API key and run somewhere other than the worker host, the machine whose worker process handles sessions. Setting `ANTHROPIC_API_KEY` on that host exposes an organization-scoped credential to the agent's tool calls. On a cloud platform, other credentials replace both keys.